`/config` is the Claude Code command for settings such as theme, editor mode and verbose. Version 2.1.119 changed how those settings are stored: they now persist to `~/.claude/settings.json`. They also participate in project/local/policy override precedence, the ordering that decides which value applies when project, local or policy settings define the same option.